Late on a Friday, an engineer at a pet-adoption platform pastes a cURL sample into a terminal to delete a finished matching session. The company runs the agent server itself, and the sample's address still begins with `https://api.anthropic.com`.

That line needs editing before it runs. With self-hosted Claude Managed Agents, the client has to be pointed at the company's own server. In a cURL sample, that means swapping the host:

```text
https://api.anthropic.com  ->  $ANTHROPIC_BASE_URL
```

If the original address stays, the credential in the request is sent to Anthropic. The same swap applies to each cURL sample in the cleanup, including the calls that archive the session and the later one that deletes it.